**What does the `@` do in this `ant` YAML?**

*I inherited a shell script that feeds the Anthropic CLI a body containing `system: "@./prompt.txt"`. Is that a variable?*

It is an `@file` reference. In a stdin body or a structured flag value (one that takes YAML or JSON), `ant` replaces a string that starts with `@` with the contents of the local file it names. Write it in quotes:

```sh
ant beta:agents create <<'YAML'
name: Research Agent
model: claude-opus-5-6
system: "@./prompt.txt"
YAML
```

One exception applies. A stdin body can't load a file into some nullable strings inside an object, such as `agent.system` on `beta:sessions create`; there the path is sent as text, and the object has to be passed as a flag instead.